**I installed the offline package and disabled auto-updates, so I figured we were done. Why does the firewall still log Claude Desktop calling downloads.claude.ai?**

Check the model catalog settings, because turning off updates doesn't cover that request. In an offline deployment of Claude Desktop on third-party (3P), the app keeps requesting the model catalog from `downloads.claude.ai` until you change one of two settings:

- Set `modelCatalogEnabled` to `false` to turn the catalog off.
- Point `modelCatalogUrl` at a mirror inside your network, so the app fetches the catalog from there.

Either one is enough for the catalog. It's a separate deployment step from setting `disableAutoUpdates` to `true`, and an air-gapped rollout needs both steps.